**Last round's Claude config came out cheaper but scored worse, and I can't tell which of my changes did what. How should I set up rounds?**

Move exactly one lever per round. A lever is one axis of the cost-reduction search, such as the model, the effort level or a prompt edit. Pair the move with a frozen arm that stays unchanged.

With several axes moving together, the result cannot be attributed. The saving could belong to one change and the lost quality to another, and the combined numbers won't separate them. With a single axis moving, both wins and regressions can be traced to that one change. For your case, split last round's bundle into separate rounds and test each change on its own against your eval.